**Q: How thorough does the company research need to be before initiating-coverage will assemble a report?**

Before Task 5 (Report Assembly) begins, the initiating-coverage skill from Anthropic's anthropics/financial-services repository runs four checks on the company research document produced in Task 1. The document must exist and run 6-8K words. Management bios must be complete, at 300-400 words each for 3-4 executives. The competitive analysis must cover 5-10 competitors, and the risk assessment must cover 8-12 risks. A research document that profiles only two competitors, for example, falls short of the checklist. When any verification fails, the skill's instruction to Claude is to stop and complete the missing task first.